**Fire a scheduled deployment right now?**

*Claude Managed Agents. Don't want to wait for cron to test my deployment. It's currently paused, if that matters.*

Call RunDeployment, which starts a manual run immediately:

```
POST /v1/deployments/{deployment_id}/run
```

The paused state is no obstacle. In Claude Managed Agents (beta), pausing a scheduled deployment suppresses only its scheduled triggers, and the run endpoint works while paused, so you don't have to unpause just to test. A run started this way is marked with `trigger_context.type: "manual"`. If you use the Python or TypeScript SDK, the method is `client.beta.deployments.run`, and it sets the `anthropic-beta: managed-agents-2026-04-01` header automatically.